**Q: I'm Admin in the Claude Console already. Good to start setting up EFS?**

That's one of three requirements. Before setting up Enterprise Frontier Safeguards (EFS, in beta) on Claude Platform on AWS, you need:

- the Admin role in the Claude Console, which you have
- access to EFS for your organization
- IAM permissions for your IAM principal

The Admin role alone doesn't cover the other two, so confirm that your organization has been given EFS access and that your IAM principal has the necessary permissions. Keep in mind that getting access turns on the Compliance API for the organization, and that removing access later goes through your Anthropic account team.